The 1M-token context window of Claude Opus 4.6 and Claude Sonnet 4.6 lets users load very large inputs and use them directly, according to Anthropic. Its examples were an entire codebase, thousands of pages of contracts, and the full trace of a long-running agent, including tool calls, observations, and intermediate reasoning. Anthropic said the engineering work, lossy summarization, and context clearing that long-context work previously required are no longer needed.